An engineering manager is reviewing a plugin one of his developers wants to add to Claude Code. The team pays for documentation work with prepaid credit, and his concern is practical: could a lookup made from the coding session end up launching a new job or using up that credit?

For the Fibtec DocuGen plugin in the Claude marketplace, the answer is no. Its listing describes it as read-only: "it cannot upload, start, spend or download." What it does is report DocuGen credit and the status and delivery facts of documentation sessions. The developer can use it to see how things stand, but uploading material, starting a session, spending credit and downloading results are all outside what the plugin can do, so those steps cannot happen through it.